**Branching on `evaluated_permission` in an async-tools handler (Python)**

`event.evaluated_permission` tells a Python client what to do with a tool call in a Claude Managed Agents session created with async tools, the setting that lets the agent keep working while calls run. The handler reads it on `agent.tool_use`, `agent.mcp_tool_use` and `agent.custom_tool_use` events as each arrives. The value `"ask"` starts an approval thread, `"allow"` on a custom tool starts a thread that runs the tool, and `"deny"` runs nothing.

```python
# confirm() asks for approval; run() executes your custom tool
is_custom = event.type == "agent.custom_tool_use"
if event.evaluated_permission == "ask":
    threading.Thread(target=confirm, args=(event,), daemon=True).start()
elif event.evaluated_permission == "allow" and is_custom:
    threading.Thread(target=run, args=(event,)).start()
```